# How to Sort Required and Runtime Values for a macOS Zoom Video SDK App

The partner-built Zoom plugin for Claude, in the GitHub repository anthropics/knowledge-work-plugins, documents macOS settings in its Video SDK skill at `partner-built/zoom-plugin/skills/video-sdk/macos/references/environment-variables.md`. The steps below sort an app's values the way that file does.

1. **Start with the full list.** The file's table covers five environment variables for a macOS Zoom Video SDK app, of which three are required and two are set at runtime.

2. **Identify the required three.** They are these:

   ```text
   ZOOM_VIDEO_SDK_KEY
   ZOOM_VIDEO_SDK_SECRET
   VIDEO_SDK_TOKEN_ENDPOINT
   ```

   The secret's requirement is qualified as "server only".

3. **Have the app's workflow produce the session name.** `VIDEO_SDK_SESSION_NAME` is one of the two runtime variables. It identifies the session or topic, and the app workflow generates it.

4. **Read the display name from the user profile.** `VIDEO_SDK_USER_NAME` is the other runtime variable. It sets the display name used in the session, and its value comes from the application's user profile.

5. **Treat the token separately.** `VIDEO_SDK_TOKEN` is not one of the five variables in the table. The file lists it on its own as a runtime-only value, and it states that a server generates the token and that the token is short-lived.

Sorted this way, the app has three required variables, two runtime variables that originate in the application, and one runtime-only token that originates on a server.